**Q: We paused an agent on self-hosted Claude Managed Agents, the status reached `paused`, and a sandbox pod is still alive. How does that happen?**

The `paused` status reflects only what the server has recorded about the agent's own sessions. A sandbox can outlast it in these cases:

* The sandbox's session is terminated, archived, or deleted.
* The sandbox's worker lost contact with the server.
* Someone force-stopped the sandbox's work item.

Pay attention to the last case if you suspect a compromise, since code running inside the sandbox can force-stop the work item itself. To find terminated or archived sessions, list them in Python with `client.beta.sessions.list(agent_id=agent.id, include_archived=True)`, where `agent` is the retrieved agent. Only an administrator sees every session. You might need to stop the surviving sandbox yourself.